**Stopping a Claude task for a while, or running it right now**

Going on vacation and don't need the standup summary? Pause the scheduled task and resume it when you return, with no need to delete it. If instead you want the weekly report on Wednesday rather than Friday, trigger an on-demand run. Users on paid Claude plans find all three actions, pausing, resuming, and running on demand, on the **Scheduled** page, whose direct address is claude.ai/scheduled-task.